**Is a raw row count good enough for Security posture thresholds?**

*Ten rows in the table means ten changes, right? I'd rather skip extra steps.*

Don't rely on raw rows. Before any detection rule counts Security posture activities from the Claude Compliance API Activity Feed, deduplicate them by `id`, so that each activity contributes once to the total. You can do that before the rule runs in your security information and event management (SIEM) system, or in the count itself. Anthropic's sample rule for one person making many attestation changes counts distinct IDs in its last line:

```sql
| where count(distinct id) >= 10
```

The 10 there is only an example threshold. Whatever number you pick, compare it with the count of unique `id` values.